**"Bound to a different conversation": two causes that are easy to miss**

The "bound to a different conversation" 400 error on Claude Opus 5.6 arises when content before a returned thinking block has changed, and it can appear even when no one meant to edit the history. Leaving an empty thinking block out of the messages can trigger it. A change in an MCP server's tool list can too. For the same reason, any migration fix or prompt adjustment that alters the system prompt or tools belongs in new conversations, not in ones already under way.